**Translation table: from an owner's remarks to an eval design**

People who own a Claude-powered app describe quality in everyday terms. The `/claude-api build-eval` workflow converts those remarks into rubric criteria (the statements a judge model checks) or into measurements. The table follows an imagined developer-help assistant.

| The owner says | The eval design does this |
|---|---|
| "It shouldn't cite Wikipedia." | Writes the principle, "cites credible sources", and hard-codes no domain. |
| "It should be concise, and it shouldn't ramble." | Checks whether two criteria would score one underlying quality twice, and avoids the double count. |
| "It must say the API returns field X." | Offers to verify the claim against docs or code before adding it, because a rubric can hallucinate as readily as any generated text. |
| "Shorter is better, but not at the cost of completeness." | Treats this as a tradeoff and prefers a continuous measure. A cutoff can be applied afterwards, while a pass/fail grade discards the shape of the tradeoff. |
| "I also need to know what it costs." | Records cost as a side-channel metric on every case. |

Side-channel metrics are the figures gathered beside quality, such as time per turn, cost per call and output tokens. The ones the owner chose are captured whichever grader judges quality. They occupy their own columns instead of being blended into the quality score, and they are stated in absolute terms first, as in "19.8 s/turn, $0.031/call, 480 output tokens".

The finished proposal has two lists. One names the criteria that were kept, and the other names those that were considered and dropped, with a line explaining why. An owner who sees "friendly tone" among the dropped items can ask for it back, and does not have to wonder whether anyone thought of it.